Preparing a class on technology ethics, a community college instructor wants a term for building software with the people it affects instead of surveying them at the end. Alistair Stephenson, Chief Strategy and Impact Officer of the National Domestic Workers Alliance (NDWA), calls this "dignity-driven AI." It is his name for the approach behind Ask Aya, the support tool for domestic workers that NDWA built on Claude. His definition, quoted in Anthropic's case study, reads: "Dignity-driven AI is the type of AI that serves the people most affected by technology, and where those people aren't treated as an afterthought or a focus group." For a classroom example, the instructor can point out that workers chose Ask Aya's name and logo and helped design and vet the product.